An organization whose team uses Claude heavily pays more than one whose team uses it lightly with the same number of seats, because consumption is charged on top of a fixed amount for platform access. This is how the Claude Enterprise plan is billed under its current seat model: a fixed seat fee covers access, and separate usage charges follow actual consumption. Anthropic may change both the pricing and the plans at its discretion.